**Can my university ever see my chats in Claude for Education?**

*A friend told me nobody at the school can ever get at what I type or upload in my Claude for Education account. Can I count on that?*

Your friend is overstating it. The Primary Owner, whom your university's organization designates to manage your account and its data, can request access to your user data through data exports. An export may contain your conversations with Claude, the files you uploaded and your usage patterns. What is true is that Primary Owner Data Exports are disabled by default on Claude for Education. To get them, the Primary Owner must contact Anthropic support to request and enable access, which is the route for universities with a legitimate need to access data.